# Refactoring note: making a shipping-label tool run once per call

A Python client for Claude Managed Agents (beta, header `managed-agents-2026-04-01`) buys shipping labels through a custom tool, meaning a tool that the application itself executes. It used to run the tool for every ID listed by a `session.status_idle` event. With async tools, where the agent can continue while a call waits, several idle events can list the same call, so labels were bought twice.

The refactor answers allowed calls on arrival and remembers what has run. `call_tool` is the application's own function.

```python
executed = set()

def answer_allowed_call(event):
    if event.id in executed:
        return
    executed.add(event.id)
    client.beta.sessions.events.send(
        session.id,
        events=[{
            "type": "user.custom_tool_result",
            "custom_tool_use_id": event.id,
            "content": [{"type": "text", "text": call_tool(event.name, event.input)}],
        }],
    )
```

The `agent.custom_tool_use` event supplies the tool name and input. Its ID goes into `custom_tool_use_id`, which links the result to the call, and the output travels as content blocks in `content`.

Sessions without async tools still emit an idle event with `requires_action` for a call that was answered early. The client ignores it. Resending would accomplish nothing, since the server accepts a second result for a call but gives it no effect.

Reconnecting to a paused session needs further checks:

- Take the calls to answer from `stop_reason.event_ids` on the newest `session.status_idle` event. With async tools that list can be incomplete.
- An approved call keeps showing `ask` as its `evaluated_permission`, so look through the session's events for your `user.tool_confirmation` before confirming again.
- Skip a call whose session thread has terminated.
- Skip a call whose thread already has an `agent.tool_result` or `user.custom_tool_result` for it that you didn't send.